`"cloud"` and `"self_hosted"` are the two values that `config.type` takes on a Claude Managed Agents environment. Under `"cloud"`, the container where tools execute is run by Anthropic. Under `"self_hosted"`, bash, file operations and code execute on infrastructure that you control, while `web_search` and `web_fetch` keep running on Anthropic's servers. Choosing `"self_hosted"` does not relocate the agent loop, which Anthropic's orchestration layer continues to run. Tool inputs and outputs also keep travelling to Anthropic's control plane, because that is how the model sees results.